Memory stores, memories and memory versions face two Claude API restrictions in a `limited` cloud sandbox in Claude Managed Agents (beta). Calls that create, update or delete memory stores or memories, archive a memory store, or redact a memory version already return 403 with any organization's key. Calls that read memory stores, memories or memory versions return 403 when the key belongs to an organization other than the session's, and that error arrives in stages from December 14, 2026.